A tool call that can wait for the client to approve or deny it is what the `auto` permission policy allows in Claude Managed Agents. Expressing that policy depends on the format. In an API request the object is `{"type": "auto"}`. In HCL for Anthropic's beta Terraform provider, `auto` turns into the key and points at an empty object, `{ auto = {} }`. On an `anthropic_beta_agent` resource, the toolset-wide default looks like this:

```hcl
tools = [{
  agent_toolset_20260401 = {
    default_config = { permission_policy = { auto = {} } }
  }
}]
```